**Who attaches the token to an agent's MCP requests?**

Your application does not add the token to MCP (Model Context Protocol) traffic in Claude Managed Agents; the platform injects it when the agent connects to a server. For that to happen, the token must sit in a vault, Anthropic's managed credential store, attached to the session through `vault_ids`. The credential names its server in `mcp_server_url`, and its type must be `mcp_oauth` or `static_bearer`. No other way of authenticating an MCP server exists, and the agent's `mcp_servers` array has no auth field.